# How to Write a Notification Hook for Claude Code

A Notification hook runs a command when Claude Code sends a notification. The steps below follow the example configuration in the hooks-patterns reference of the claude-automation-recommender skill, which ships in the claude-code-setup plugin.

**Step 1: Pick a matcher.** A matcher filters notifications by type. Use `permission_prompt` for the moment Claude requests permissions, and `idle_prompt` for when Claude is waiting for input after 60+ seconds idle.

**Step 2: Build the JSON structure.** Start with a top-level `"hooks"` object whose keys are event names, in this case `"Notification"`. Its value is an array. Every entry in the array has a `"matcher"` and its own `"hooks"` array, which holds objects with `"type": "command"` and a `"command"` string.

**Step 3: Fill in the commands.** The example plays a sound with `afplay` for permission prompts and uses `osascript` to display "Claude is waiting", titled "Claude Code", when Claude is idle.

```json
{
  "hooks": {
    "Notification": [
      {
        "matcher": "permission_prompt",
        "hooks": [
          {
            "type": "command",
            "command": "afplay /System/Library/Sounds/Ping.aiff"
          }
        ]
      },
      {
        "matcher": "idle_prompt",
        "hooks": [
          {
            "type": "command",
            "command": "osascript -e 'display notification \"Claude is waiting\" with title \"Claude Code\"'"
          }
        ]
      }
    ]
  }
}
```

The double quotes inside the `osascript` command are escaped with backslashes because the command sits inside a JSON string.

**Step 4: Save it.** Hook configurations go in `.claude/settings.json`, and the skill recommends creating the `.claude/` directory if it does not exist.